`/mcp` behaves differently on each remote surface of a Claude Code Remote Control session. Typed in the Claude mobile app, it returns a text summary of MCP server status instead of opening the picker. Typed on its own on the web at claude.ai/code, it doesn't return that summary; it opens a directory of claude.ai connectors.